**Decision Guide: Find, Filter or Share in the Gadget Flow Plugin for Claude**

Skills in the Gadget Flow plugin for Claude are named capabilities, each described with the kinds of request it is meant for. Three of them can be told apart by asking what the shopper wants at that moment.

**Is the shopper looking for something, or wanting to read about it?** This is the territory of find-gadgets. It locates gadgets, products or gift ideas on Gadget Flow, and it can read a Gadget Flow product page, review or blog guide. Typical cues are a request to find a gadget or gift and a question about what Gadget Flow has.

**Has the shopper added a condition?** A newly stated budget, or the word "under" before a price, points to filter-gadgets. Budget and price range are only two of the ways it narrows Gadget Flow products. The others are category, brand, collection, use case, must-have features, availability and current discount.

**Does the shopper want another person to see the results?** When someone asks to share, send or forward them, share-gadgets applies. Its output is a short list containing Gadget Flow links, ready for a person to copy and share. The list can be built from products, from a comparison or from a blog guide.

Blog guides come up in two of these branches. Reading one is a job for find-gadgets, while putting one into a list of links for somebody else is a job for share-gadgets.